Marisol, a frontend engineer, approved a pull request that touched the web code. Later the author pushed changes to a payments directory, where only the payments team counts as approvers. She expected her approval to lapse and noticed that it still counted.

This is expected in Claude Approvals when the policy file, `.claude/approvals.yml`, has a `reuse` key, the key that says which earlier approvals and classifier answers continue to count after a push that changes the diff. Once a policy file has that key, a person's approval can still count after a push that changes only files where the approval couldn't count. Files whose rules name only other approvers are one example:

```yaml
    paths: ["services/payments/api/**"]
    verdict: { claude: comments, seats: [{ count: 1, from: acme/payments }] }
```

Marisol isn't in `acme/payments`, so a push limited to those files can leave her approval in place.